**We're going with a self-hosted environment for Claude Managed Agents. Do we have to write the worker process ourselves?**

Prebuilt workers exist to drive a `self_hosted` environment in Claude Managed Agents (beta). They come with `ant beta:worker` CLI flags, environment variables, filesystem paths and SDK helper options.

One duty is specific to this setup. For sessions with `self_hosted` environments, your integration is responsible for providing results for `agent_toolset` calls, which travel as `user.tool_result` events. The SDK helpers and the CLI handle that automatically, so look at them before writing the logic by hand.